**Q: What should I review before the AI Fluency for Small Businesses final quiz?**

Review three areas. The 7 questions in the final quiz of this Claude Academy course revisit the 4D Framework, which is the framework the course works with, along with its loops. They also cover how the course applies the framework and loops to research, to business data and to everyday workflows. The third area is the course's guidance on AI use policies. Going back over all three prepares you for the passing score of 80% or higher.